# How to cache a photo-inspection conversation with the Claude Messages API (Python SDK)

An inspection app has fixed instructions and a chat in which users attach photos. Prompt caching lets Claude resume from the part of the request that repeats.

**1. Turn it on.** A top-level `cache_control` enables automatic caching, which puts the breakpoint on the last cacheable block.

```python
client = anthropic.Anthropic()

response = client.messages.create(
    model="claude-opus-5-6",
    max_tokens=1024,
    cache_control={"type": "ephemeral"},
    system=INSPECTION_GUIDE,
    messages=history,
)
print(response.usage.model_dump_json())
```

`INSPECTION_GUIDE` is your instruction text and `history` is the conversation so far. `ephemeral` is the only cache type, and the entry lives 5 minutes unless you set the 1-hour duration.

**2. Know what is eligible.** Tool definitions in `tools` and content blocks in `system` can be cached. Within `messages.content`, text, tool use and tool result blocks qualify in user and assistant turns, while images and documents qualify in user turns. Marking with `cache_control` and automatic caching both work for these. An empty text block cannot be cached.

**3. Expect photos to reset one layer.** Adding or removing an image at any position invalidates the messages cache. The tools and system caches stay valid. A change to `tool_choice` has that same limited effect.

**4. Consider explicit breakpoints.** Placing `cache_control` on individual blocks lets sections be cached independently, and the extra breakpoints cost nothing. You are billed for writes (base input price plus 25 percent at the 5-minute lifetime), for reads (below base input, at a rate that varies by model) and for uncached input at the regular price.